Reviewing a colleague's setup, security engineer Samir asks two questions: how many secrets are involved, and whether separate containers keep one agent job apart from another.

The self-hosted Docker demo in Anthropic's claude-quickstarts repository uses a single credential, the environment key. The host's poller claims work with it, and `on-work.sh` passes it into each container. Inside, `ant beta:worker run` uses the key for the session's event stream, the lease heartbeat and the skills download.

That design answers the second question. An agent runs arbitrary bash, so it can read its container's environment, where the key is. The containers therefore limit the blast radius for the host but do not isolate sessions from each other.

For isolation between sessions, Samir can study the `docker-memory/` variant. There the environment key never enters a container, and each one authenticates with a per-session token. That variant also shows what the split costs.